Oluwaseun administers Claude Desktop for a research lab. He set `autoModeEnabled` to `false` and assumed nothing would check Claude's terminal commands automatically, yet a nightly scheduled job had one of its commands stopped.

What he met is the review of shell commands in Manual mode. With Claude Models on Google Cloud (Anthropic managed) in Claude Desktop 19.39161.1 or later, a session in the Claude tab in **Manual** mode asks the inference provider to review Claude's shell commands and the sub-agents that Claude starts. This happens even where `autoModeEnabled` is `false`. It covers a scheduled task's runs as well as chats with advanced file analysis turned on, and a command that the review flags doesn't run.

No Claude Desktop setting turns the review off, so Oluwaseun has no configuration key to change for it.